`modernize-verify`, the verification command of the code-modernization plugin for Claude Code, is meant to run after one of the plugin's build commands: `transform`, `uplift` or `reimagine`. Its instructions recommend a fresh session if one is possible. The reasoning is stated in the command itself: "what the build left behind is a claim, and this command re-runs it." Results from the build are therefore not accepted as proof until they have been reproduced.